Looking through the sandbox for stored memories turns up no mounted directory when a Claude Managed Agents agent runs on Amazon Bedrock. That is expected on this platform, where memory stores, the beta feature for persistent cross-session memory, are reached another way. The service itself runs the access mechanism, and the agent uses it to get to the store. That mechanism is the memory tools.